**Finding which tests failed and why**

After a build breaks, the usual questions are what went wrong and which tests failed. Claude can help with the first by pulling that build's failure logs, and with the second by examining a job's test results to identify the failing tests and the reasons. These abilities come from the CircleCI connector, whose tool list on the Claude marketplace includes `get_job_logs` and `list_job_tests`.